# Design note: what a Claude Code mod should do when the user presses Esc

A mod that does work on its own has to plan for the user stopping a running turn in Claude Code, whether with Esc or **Stop**. The interruption affects work already under way in a hook and new work the mod tries to begin.

**Work inside a hook.** The `next` argument of a hook carries `next.signal`, an `AbortSignal`. It aborts when the event being handled is abandoned, and a user interruption is one such case. The design rule is to pass the signal to every long-running operation in the hook.

**New work.** Until the user's next input, such as a message at the prompt, mods API calls that start new work in the session are refused. The marker in a result or error is `the session was stopped and nobody has sent input since`. A `$.agent.spawn` call made in this window, for instance, resolves with `{ deny: '<reason>' }`, with that string as the reason, and starts no subagent. Apart from `$.prompt.submit` and `$.command.run`, this handling requires Claude Code v2.1.304 or later.

**What the user sees.** In an interactive session, the `type a message to continue` toast can appear when the refused call was a `$.session.send` to a finished subagent or an agent team teammate, or a `$.tool.call` of Bash with `run_in_background: true`, Monitor, or CronCreate.

**Recovery.** Claude Code doesn't queue or replay refused calls, so the mod owns the retry, and a `turn.complete` hook is the place for it. That event isn't proof that the user has responded. It can fire for the interrupted turn and for a subagent's turn before any input arrives, and a retry at that point is refused again. The mod should hold the arguments until a later `turn.complete`.